**Q: Our monitor has been red for a while now, so I keep wanting to say the problem has lasted that whole time. How does the claude-tag-oncall plugin say to work out how long it really lasted?**

Read the raw series at native resolution and state how long the condition actually held. The checklist for the plugin's `incident-investigate` skill separates a monitor's evaluation window, the span of data it looks back over, from the real duration of the problem. A monitor with a 15-minute window can still be red ten minutes after a two-minute blip ended.

The same checklist says to check whether the signal has already recovered before starting the investigation. If it has, say so immediately, and then decide whether it still needs explaining.